Once a Managed Agents (beta) agent needs a particular speed, effort level or serving geography, a plain model name is no longer enough. The name moves into an `id` field, and the extra settings sit beside it as `speed`, `effort` and `inference_geo`. This structure is the `model` config object accepted on agent create. If none of those settings is wanted, the shortest choice is the bare string, which gives `standard` speed.

```typescript
// TypeScript, client.beta.agents.create fields
model: { id: "claude-opus-5-6", inference_geo: "us" }  // config object
model: "claude-opus-5-6"                               // bare string
```